Ninety seconds is the longest an agent sits idle in one wait for a teammate in the Claude Cookbook's Python multi-agent latency notebook. After that, the tool result reads "no messages yet (waited 90s)" and control returns to the agent; the tool with this timeout is `wait_for_message`. Senders also learn whether their note landed. The result names who received it and flags recipients that were not running, which is the job of `send_message`.

```python
missed = [r for r in ids if r not in sent]
out = f"delivered to {sent or 'no one'}" + (f"; not running: {missed}" if missed else "")
```